**Troubleshooting: "I'm an Admin, but I can't change our Claude organization settings"**

**Symptom.** You manage people in your nonprofit's Claude Team or Enterprise organization. You've started Claude Academy's tutorial on data handling and AI use policy, and you can't change the organization settings that it configures.

**Likely cause.** Your role is Admin. In a Claude organization, an Admin invites and removes people but can't change those settings. The tutorial is meant for someone who holds the Owner or Primary Owner role.

**Check.** Open Organization settings > Members and find your role:

- **Primary Owner:** There is one per organization, usually the person who set up the account. This role does everything an Owner does and can also run an organization-wide data export.
- **Owner:** Changes the organization settings that the tutorial covers.
- **Admin:** Handles invitations and removals only, without access to change those settings.
- **User:** Uses Claude and sees only their own chats and what colleagues share.

**Fix.** If you're listed as Admin, pair up with an Owner and go through the tutorial together.

**Related: "I want to control whether staff can share projects."** A project is a workspace with its own instructions, files and chats. Whether projects can be shared or made public at all is an Owner's decision. "Public" here means visible to everyone in your organization, not to anyone outside it. Sharing a project passes along its instructions and files but leaves out the chats inside it.

**Related: "I'm an Owner, but I can't run the organization-wide data export."** That is expected. The export belongs to the Primary Owner, so ask the person who holds that role.